**Naming permitted Claude workspaces in AWS KMS policy JSON**

Shutting unlisted Claude workspaces out of an AWS KMS customer-managed encryption key (CMEK) takes a statement that is conditioned on the Anthropic organization ID and on the workspaces' compartment IDs:

```json
{
  "Sid": "AllowAnthropicCMEKCrypto",
  "Effect": "Allow",
  "Principal": {
    "AWS": "arn:aws:iam::915198916910:role/anthropic-cmek-client-us"
  },
  "Action": ["kms:Encrypt", "kms:Decrypt"],
  "Resource": "*",
  "Condition": {
    "StringEquals": {
      "kms:EncryptionContext:anthropic:org_uuid": ["<ORGANIZATION_UUID>"]
    },
    "StringEqualsIfExists": {
      "kms:EncryptionContext:anthropic:compartment_uuid": ["<COMPARTMENT_UUID>"]
    }
  }
}
```

Both placeholders take real IDs, and one extra statement is needed if the key already protects data. This JSON takes the place of the existing statement named `AllowAnthropicCMEKCrypto`.